Wei maintains an open-source data-cleaning library and built a Claude plugin that helps people use it. He has been emailing a zip of the plugin to each person who asks, and requests now arrive from dozens of companies he has never heard of.

Sending the file suits an individual outside his organization, and both **Share** and **Publish to org** stop at his own Team or Enterprise organization. For an audience wider than that, Claude plugins have another route with two steps. First, Wei puts the plugin in a Git repository as a folder. Then he shares it through one of two channels: his own marketplace or the directory.

Since his library already lives in Git, adding the plugin as a folder is the first thing he does before choosing between those two channels.